"[Retiring] Intuit QuickBooks" is a Claude connector whose listing promises fast read-only answers on payroll and QuickBooks Capital. A user can look up payroll details and can check QuickBooks Capital loans and peer lending benchmarks. Two payroll actions go beyond lookups: when needed, the user can add an employee or set base pay. The connector will stop working in January 2027.